A job that loops over linked organizations and records zero failed controls whenever Security posture results are not found would report something that the Compliance API never said. Not found carries no information about failures. Immediate retries are also discouraged, and inspecting the response will not reveal the reason, since all causes share one body with nonexistent paths. This is how `GET /v1/compliance/organizations/{organization_id}/security_posture` behaves for every 404 `not_found_error`.